A failed CI run or an incoming chat message can be what sets Claude Code to work. The event is pushed from Discord, Telegram, a similar chat app, or a server that you operate, and it arrives in a CLI session running on your own machine. The feature that delivers such events is called Channels, and you get it working with a channel plugin that you install or with one that you build yourself.